An `actor` in the Claude Code Analytics API is the user or API key that performed Claude Code actions, and it is the field to group by when computing daily totals. One record holds metrics for just one combination of dimension values, such as `terminal_type`, `customer_type`, `subscription_type` and `is_remote`. The same actor can therefore appear in several records for a single day. Adding up all of that actor's records yields the daily figures, for instance total lines added or total commits.